Your servers are ready, yet Helm reports a failure while you start the old server on a restored database. In a Kubernetes deployment of self-hosted Claude Managed Agents, this combination can follow the server chart's deployment:

```bash
helm upgrade cma-server kubernetes/server/chart --namespace cma-server -f cma-server-values.yaml --wait
```

One possible cause is a credential that postdates the backup. Look at the environment key of the dispatcher, the component that manages sandboxes, since that key might be more recent than the data you restored.